**Q: My Claude Code cloud setup script runs `docker compose up` and starts the database. It worked in the first session, but nothing is running in the second. Is the cache broken?**

The cache is working as designed. A Claude Code cloud environment's cache is a snapshot of the filesystem, so it preserves what the setup script wrote to disk: installed packages, pulled Docker images, and files. Anything that was only running is lost, including a database the script started, a `docker compose up` stack, or any other background process. Later sessions start from the snapshot and skip the script, so nothing relaunches them.

Start those processes in each session instead. You can ask Claude to do it, or use a SessionStart hook, which runs after Claude Code launches on every session, including resumed ones.